Someone who updated Claude Desktop in early September 2026 and could no longer flag a chat as unread was seeing an intended removal. The 2026-09-04 release, numbered v1.46388.1, took that action away for chats. Its label had been "Mark as unread", and the release notes listed the removal under the General heading.